**Q: My MCP tools mostly call a third-party API. What does Anthropic's mcp-builder skill expect of those outbound calls and of the typing around them?**

The quality checklist in the mcp-builder skill's Node/TypeScript SDK v2 guide (anthropics/skills repository) sets two requirements for upstream requests, meaning the calls your server makes to the service behind it. They should pass `ctx.mcpReq.signal`, the signal on the handler's `ctx` context, and they should have a timeout. If you know v1 of the MCP TypeScript SDK, `ctx.mcpReq.signal` is the v2 replacement for `extra.signal`.

On typing, the checklist calls for strict TypeScript with no `any`. It also says to validate upstream data wherever that data feeds `structuredContent`, the structured data field of a tool result.